**Q: Main auto-updater is off in my Claude Code setup. Any way to keep plugins updating anyway?**

Use the `FORCE_AUTOUPDATE_PLUGINS` environment variable, which Claude Code 2.1.2 added. It allows plugin autoupdate even when the main auto-updater is disabled. Two other 2.1.2 changes matter if you write hooks or build on the SDK. The input passed to SessionStart hooks gained an `agent_type` field, which is populated if `--agent` is specified. For the SDK, the release changed the minimum peer dependency on zod to ^4.0.0.